An accountant's side project writes spreadsheet macros from plain-English descriptions. Its Python call to Claude Sonnet 5 skips the reasoning step:

```python
client.messages.create(
    model="claude-sonnet-5",
    max_tokens=4096,
    thinking={"type": "disabled"},
    output_config={"effort": "high"},
    messages=[{"role": "user", "content": "..."}],
)
```

Changing only the model ID to Claude Sonnet 5.6 produces a 400 error, since that model can't run with thinking disabled. The working version is:

```python
client.messages.create(
    model="claude-sonnet-5-6",
    max_tokens=20000,
    thinking={"type": "adaptive"},
    output_config={"effort": "low"},
    messages=[{"role": "user", "content": "..."}],
)
```

Besides the ID, three values differ. The thinking type is now `"adaptive"`, letting the model determine when and how much to think. Effort, which controls the amount of thinking, falls from `"high"` to `"low"` to keep it small. `max_tokens` climbs from 4096 to 20000 because thinking uses output tokens, and about 16,000 extra suits coding work. The code that reads the response must also handle thinking blocks.